On a train, Fatima is reviewing for her pharmacy exam by talking with Claude. The replies begin to stutter and drop out, and a few minutes later Claude goes silent altogether.

Choppy or cut-off audio in Claude's voice mode points to three checks. Fatima should look at her internet connection, since voice mode works best on a stable one; close other apps that may be using significant system resources; and make sure her phone has enough battery, because voice processing draws more power than text. When Claude stops responding in voice mode, the list is a little different. She should see whether she has reached her usage limits, try leaving voice mode and entering it again, and confirm that the connection is stable.